**Decision Guide: Which Action Word a Zoom Scope Uses**

A Zoom granular OAuth scope is a per-endpoint permission string, and its second segment is an action word such as `read`, `write`, `update` or `delete`. The endpoint's title does not always predict that word. These cases come from `granular-scopes.md`, the reference in the OAuth skill of the Zoom plugin for Claude (Anthropic's knowledge-work-plugins repository).

**If the app adds something, the word is `write`.** Assign a role uses `role:write:member`. Create a new secondary calendar uses `calendar:write:calendar`. Subscribing an account to a plan uses `billing:write:subscribe_plan:master`, and subscribing a subaccount to an additional plan uses `billing:write:subscribe_additional_plans:master`.

**If it changes something, the word is `update`.** A calendar is changed with `calendar:update:calendar`, a base plan with `billing:update:plan:master`, and an account's additional plan with `billing:update:additional_plans:master`.

**If it cancels a billing plan, the word is still `update`.** Cancel a base plan is `billing:update:cancel_plan:master`, and Cancel additional plans is `billing:update:cancel_additional_plans:master`.

**If it removes a role assignment or a calendar, the word is `delete`.** Unassign a role uses `role:delete:member`, and deleting a calendar owned by a user uses `calendar:delete:calendar`.

**If it only looks, the word is `read`.** List members in a role uses `role:read:list_members`, and Get the specified calendar uses `calendar:read:calendar`.

Suffixes differ by area. The role membership scopes also come with `:admin` and `:master`, the calendar scopes also come with `:admin`, and the six plan scopes above are listed as master-only.